**Checking that an MCP server is what it claims to be**

Before a Model Context Protocol (MCP) client dispatches to a server, there is the question of whether that server's claims about itself hold. Requirements for settling it involve trust roots, signed assertions, and where registry-level verification ends and protocol-level verification begins. The MCP community calls this topic server identity, attestation and admission, and it is in scope for the Security Interest Group.